Suppose you have just assigned work to Claude in a Slack thread and want to know what it has to go on. The thread where you tagged it is readable, and the workspace's public channels are searchable. Systems and sites outside Slack are a separate matter: whether Claude reaches them comes down to the connections your admin made. This is the basic scope of Claude Tag, the name for Claude operating in your Slack workspace.